A developer at a small logistics startup works in Claude Code every day and wants two things. She needs to put a login system on a new internal app, and she wants the tool calls that Claude makes to be checked against who is signed in and recorded somewhere she can review. One entry in the Claude plugin marketplace covers both needs. The Ory Agent Plugin is Ory's plugin for Claude Code, and its marketplace listing describes it as offering "scaffolding skills, a local Ory instance, and authentication, authorization, and audit for every tool call." The scaffolding skills help with building the login system, and the local instance lets her run Ory on her own machine. Authentication, authorization and audit apply to each tool call. She installs it with the "Add to Claude" button on the plugin's marketplace page.